**Q: I'm a regular member of our Claude organization. Where do I restrict what Claude Tag can do in our Slack channels, and can I do it myself?**

The page you want is Organization settings > Claude Tag, at `claude.ai/admin-settings/claude-tag`. It controls access, behavior, and restrictions for channels, and most of its settings apply per workspace and per channel.

As a regular member you probably can't change them. Most controls on that admin page need the Owner role in your Claude organization. On the Enterprise plan there is a second route: someone with the Claude Tag Admin permission can work with most of those controls too. Ask an Owner, or a Claude Tag admin if your organization is on Enterprise, to make the change.